A cooking-class scheduler's Python worker must shut down cleanly on Ctrl+C or a service stop, save notes no more than once every ten seconds, and report removals without carrying them out.

For Claude Managed Agents (beta) self-hosted sandboxes, `EnvironmentWorker` takes both memory store options at construction. The `/workspace` directory must exist before the worker starts.

```python
import asyncio
import contextlib
import os
import signal
from anthropic import AsyncAnthropic
from anthropic.lib.environments import EnvironmentWorker


async def main() -> None:
    environment_key = os.environ["ANTHROPIC_ENVIRONMENT_KEY"]
    environment_id = os.environ["ANTHROPIC_ENVIRONMENT_ID"]
    async with AsyncAnthropic(auth_token=environment_key) as client:
        worker = EnvironmentWorker(
            client,
            environment_id=environment_id,
            environment_key=environment_key,
            workdir="/workspace",
            memory_sync_interval=10,  # seconds
            memory_sync_deletions="log_only",
        )
        task = asyncio.create_task(worker.run())
        loop = asyncio.get_running_loop()
        for signum in (signal.SIGINT, signal.SIGTERM):
            loop.add_signal_handler(signum, task.cancel)
        with contextlib.suppress(asyncio.CancelledError):
            await task


asyncio.run(main())
```

The environment key serves as the client's `auth_token` and is also passed to the worker. The interval is a minimum gap checked after tool calls, and `"log_only"` logs what would have been deleted. `SIGINT` and `SIGTERM` cancel the task, and `contextlib.suppress` absorbs the resulting `asyncio.CancelledError`.